**How the memory tool prompts saving under context editing**

The memory tool, which lets Claude keep information in memory files, tells Claude to save its progress as it works. When it is paired with context editing on the Claude API (beta header `context-management-2025-06-27`), there is a second prompt: as the context approaches the clearing threshold, the API warns Claude to save important information before that content is cleared. Claude Opus 5.6 and Claude Sonnet 5.6 are exceptions, because the API does not send that warning on those two models.